**Q: I came across Claude for Manufacturing on GitHub. My impression is that it's more of a sample than a supported product. Is that right?**

Yes. The README for Claude for Manufacturing, a plugin in Anthropic's `anthropics/claude-plugins-official` repository, calls it a reference implementation. It states that the plugin is not actively maintained or monitored, is not accepting contributions, and is provided AS IS, without warranty. Issues and pull requests may not receive a response.

The plugin is a set of skills for the work a plant runs on: quoting make-to-order jobs, writing nonconformances and 8Ds, diagnosing breakdowns, and reporting the morning numbers.